Output that breaks your schema and is then followed by a refusal can end the attempts, with or without streaming. This holds for Claude API requests with strict tool use or structured outputs where the requested model or a fallback model is later than Claude 5.5. If the bad output was JSON, using the refusal's token may produce a 400 error: send again without it when no server tool ran, but pass the error to the caller when one did, because the tool would run and be billed twice. A bad tool call leaves no fallback credit token. These are rules of server-side fallback (beta).